A contractor building a transcription bot for a design agency asks whether, after a dropped Zoom call, the bot must look up the meeting details again or can use what it already holds.

The Zoom plugin's example Meeting SDK bot for Linux reuses its cached values in `attemptRejoin()`. It passes the meeting number, password, OBF token and bot name back to `joinMeetingWithRetry`. The OBF token lets the bot join "on behalf of" a user.

```cpp
bool success = joinMeetingWithRetry(
    cachedMeetingNumber,
    cachedPassword,
    cachedOBFToken,
    cachedBotName
);
```

The token is the exception. If `isOBFTokenExpired()` returns true, a fresh token should be fetched from the REST API first, but the sample code leaves that call as a TODO, so the contractor has to write it. If the rejoin fails, the bot calls `cleanup()` and `notifyFailure("Reconnection failed")`.